Olu, a developer-experience engineer, is piecing together the order of a week's edits to his organization's shared Claude Code memory. He has been sorting records by hand and guessing which state each edit started from.

The `claude_code_team_memory_updated` activity in the Claude Compliance API feed (`GET /v1/compliance/activities`) can carry three fields suited to this job. `previous_checksum` is the checksum of the team memory before the change, `new_checksum` is the checksum after it, and `version` is the version number of the team memory store after the change.

Olu can order records by `version` and compare one record's `new_checksum` with another's `previous_checksum`. The `previous_checksum` value is null when the team memory did not exist before the change. All three fields are optional and nullable, so some records may lack them.